**A channel identifier that begins with `slch_`**

The prefix `slch_` marks a channel's identifier in the read-only `sources` data that the Anthropic Terraform provider (beta) exposes for a Slack channel set up for Claude Tag. At the channel level, that identifier is the only attribute, and its type is String. Its name is `slack_channel_id`, and it sits in the `slack_channel` object found under each of `sources.enabled`, `sources.environment_id` and `sources.guest_policy` on `anthropic_beta_claude_tag_slack_channel`. One such path is:

```text
sources.guest_policy.slack_channel.slack_channel_id
```